**Two possible entry corners, compared**

A staircase walk looks for the cheapest Claude configuration that clears a quality floor by moving across a grid of model tiers (rows, strongest at the top) and effort notches (columns, low at the left). Both left-hand corners are low-effort cells, yet they behave differently as starting points.

| | Top left | Bottom left |
|---|---|---|
| Cell | Highest cost-plausible new-generation tier, low effort | Weakest tier, low effort |
| After a fail | Step right | Two uphill options: higher tier or higher effort |
| Choosing the next move | Settled by the result, as pass and fail prune in different directions | Both options must be probed after a fail |

The prescribed entry is the top left. An unambiguous walk is the first of three reasons. The second is that the opening probe is budget-bounded, being the top tier's cheapest cell. The third is that the top row tests the regime by showing whether the floor is within the models' reach at all.

One caveat limits the second reason: the bound covers the entry cell only. Until some cell passes, the walk has no incumbent (a best passing cell whose cost caps later probes), so moving right along the top row is cost-unbounded by construction. That is the price paid for the regime test.

The entry rule also shapes the decision about which tier forms the top row. If a tier was included by mistake, you pay for its cheapest cell, and a fail there eliminates an entire effort column. If it was left out by mistake, nothing signals the error unless the on-fail extension trigger, the walk's single upward move, happens to probe it. Doubtful tiers therefore remain in the grid.